A data scientist at a small nonprofit spends most of his week labeling open-ended survey answers one by one, with little time left to work out what they mean. He wants to know whether another team has escaped that routine.

Pacific Community Ventures (PCV), a community lender, changed that division of labor, according to the Claude case study about it. PCV has Claude tag spoken survey responses for sentiment and theme, the categorizing work that researchers call coding. Its data scientists shifted from coding every response to running spot checks, which freed time for deeper analysis.

The case study reports that PCV scaled its qualitative research to 10x or more of what the same small team could manage before. CEO Bulbul Gupta said it is "still on our team to monitor, evaluate, and assess the insights."